**Publish to org**

Publish to org is an option on a plugin's page for members on Claude Team and Enterprise plans. It publishes a plugin the member made to the organization's library. Owners decide whether publishing is allowed and whether each request waits for approval, using the Publishing setting under Policy in Organization settings. Its values are Requires review, Open and Off. With Off, Publish to org doesn't appear for members.